# Worked example: tracing a permission warning in a scripted Claude Code run

A script runs Claude Code in non-interactive mode with `-p` and text output. The project denies changes under `docs/` with the permission rule `Write(docs/**)`. In this mode, permission rule warnings arrive on stderr in their longer form, and the run prints:

```text
Permission deny rule (.claude/settings.json): Write(docs/**) is not matched by file permission checks — only Edit(path) rules are. Use Edit(docs/**) instead (Edit rules cover all file-editing tools).
```

The line supplies three things: the rule, its source in parentheses, and the replacement to write. Here the source is `.claude/settings.json`, so the developer opens that file and substitutes `Edit(docs/**)` for `Write(docs/**)`. `NotebookEdit(path)` and legacy `MultiEdit(path)` rules would be converted to `Edit(path)` in the same way, since `Edit` rules cover every file-editing tool.

The parentheses don't always hold a file that can be opened. For a rule passed through `--allowed-tools` or `--disallowed-tools`, they name the flag itself, and the fix belongs in that flag's value. A path like `claude-settings-<hash>.json` that doesn't exist on disk represents an inline `--settings` value, and the JSON given to that flag is what needs editing.

Suppose the script had used `--output-format json` so that another program could parse the result. Stderr would then show nothing about the rule, although the rule would still go unconsulted. With `json` or `stream-json` output, and in background sessions, Claude Code writes this warning and the unrecognized-tool-name warning to the debug log, keeping machine-read output clean. Running with `--debug` captures them at `~/.claude/debug/<session-id>.txt`.